New optional fields can turn up on Zoom Smart Embed events, so the code that parses them should stay permissive and accept extra fields. That advice comes from the Smart Embed Event Contract in the phone skill of the Zoom plugin for Claude, found in Anthropic's knowledge-work-plugins repository. Its reliability notes say that additional flags can appear, and they illustrate this with `enableAutoLog` behavior fields.